**Example formulas in earnings-preview-single**

The earnings-preview-single skill in the S&P Global plugin (Anthropic's financial-services repository) shows three example appendix formulas. Gross margin is gross profit divided by revenue. LTM P/E, the last-twelve-months price-to-earnings ratio, is the share price divided by the sum of four quarterly EPS figures, Q1 through Q4. Revenue y/y growth is current-quarter revenue minus year-ago-quarter revenue, divided by year-ago-quarter revenue. The growth example, with illustrative values, reads:

```html
Revenue y/y growth = (<a href='#ref-12'>Q3 FY26 Rev $165.8B</a> - <a href='#ref-3'>Q3 FY25 Rev $160.8B</a>) / <a href='#ref-3'>Q3 FY25 Rev $160.8B</a> = +3.1%
```